**We're rolling out Claude's Microsoft 365 connector with admin consent. How do I stop staff from approving other apps' access to our Microsoft 365 data on their own?**

Turn off user consent in Microsoft Entra. A Global Administrator can go to Entra ID > Enterprise apps > Consent and permissions > User consent settings and choose "Do not allow user consent". That keeps people in the tenant from approving other apps' access to your Microsoft 365 data themselves.

For Claude's Microsoft 365 connector, work or school accounts depend on a one-time consent that a Microsoft Entra Global Administrator completes before anyone in the tenant can connect, on every Claude plan.